**Q: Google Cloud shows two Claude offerings, one Anthropic managed and one Google managed. Does the Messages API work on both, or do I have to pick a specific one?**

Both variants support it. The Messages API, which provides direct model prompting access to Claude, is available on Claude Models on Google Cloud (Anthropic managed) and also on Claude Models on Google Cloud (Google managed).

Model coverage is listed the same way for the two: the status is "Available" for all models, and the API is marked stable on each. If your only concern is whether you can use the Messages API, either Google Cloud variant meets it, and you can base the decision on other requirements of your project.